One credential covers many administrative tasks in a Claude Console organization: setting workspace limits and reading organization rate limits (Rate Limits API), reporting Claude Code productivity (Claude Code Analytics API), and reporting usage and cost (Usage and Cost Analytics API or the legacy Usage and Cost API). It also handles members, invites, workspaces and Developer API keys (Admin API), and reads activity events (Compliance API Activity Feed) if created after the Compliance API was enabled. This is the Console Admin API key, which offers no scope selection and manages the organization where it was created.